Someone who wants to look through a curated library of legal AI skills while working with Claude can find a plugin for that purpose in the Claude marketplace on claude.com. Such skills hold instructions that practitioners wrote for particular legal workflows. The plugin that opens this library for browsing is Lawve AI, presented under the tagline "Discover expert-written skills for legal work".